**curl command to check a file's metadata on the Claude API?**

Set `FILE_ID` to the file's ID and `ANTHROPIC_API_KEY` to your API key, then run:

```bash
curl https://api.anthropic.com/v1/files/$FILE_ID \
    -H 'anthropic-version: 2026-10-21' \
    -H "Authorization: Bearer $ANTHROPIC_API_KEY"
```

This calls Get File Metadata (`GET /v1/files/{file_id}`), an endpoint in the beta files part of the Claude API reference. The command sends two headers: `anthropic-version` set to `2026-10-21`, and `Authorization` with your key as a Bearer token. Keep the double quotes around the `Authorization` header so the shell expands the variable. On success you get a `BetaFileMetadata` object as JSON, with fields like `filename` and `size_bytes`.